After a developer switched the model behind a real-estate listing writer, new agent sessions stopped starting. Each attempt returns status 400, the error code `async_tools_unsupported`, and a message containing `does not support async tools`.

In Claude Managed Agents (beta, header `managed-agents-2026-04-01`), this error appears at session creation when the request asks for async tools and a model involved can't use them. The message names that model, so reading it in full shows which one is responsible.

Two fixes are available. The developer can pick a model that supports async tools and keep the setting. Alternatively, the listing writer can keep its new model and drop `async_tools` from the request; the field is `asyncTools` in the Java and PHP SDKs and `AsyncTools` in the C# and Go SDKs.